Zero lost reasoning appears in every test replay of a chess-coaching app on Claude Mythos 5.1. The developer doubts the result: either the app never edits its history, or nothing is verifying the history at all.

Preserved thinking is the check in question. The API compares each replayed `thinking` block's `signature` with the system prompt, tools and earlier messages that were sent. To prove that it is running, use the self-test of `drop_block_probe.py`, a script shipped with the `/claude-api preserved-thinking-migration` workflow:

```bash
python3 <skill-base-dir>/shared/preserved-thinking-migration/drop_block_probe.py --self-test
```

The self-test makes three requests and exits non-zero when the check is not running, so the exit code settles the question. Replace the placeholder with the skill's base directory and run the command from the project directory. The script is dependency-free Python 3. Its live modes need credentials, and it does not print them.